# Code review: creating a user profile for a gateway customer (Python SDK)

A team that sells Claude API access to companies through its gateway submitted this function. It runs on each incoming request and returns a user profile ID, the `uprof_` value that tells Anthropic which end customer a request is for.

```python
import anthropic

client = anthropic.Anthropic()

def profile_id_for(customer_id):
    profile = client.user_profiles.create(
        external_user_details={
            "reference_id": customer_id,
            "country": "US",  # where our company is based
            "email_hash": "unknown",
        },
    )
    return profile.id
```

**Duplicates.** `POST /v1/user_profiles` is not idempotent. Passing a `reference_id` that was used before doesn't return the earlier user profile; it creates another. `reference_id` is your own stable identifier for the customer and has no uniqueness requirement. Create once, for example at onboarding, and store the ID.

**Wrong type.** With `access_type` missing, the result is `application`, meant for customers who use your product. Companies buying API access need `passthrough`, sent explicitly.

**Wrong country.** `country` describes the end customer, not the business making the call.

**Placeholder.** A value in `external_user_details` can be replaced later but never cleared, so `"unknown"` should not be sent. Omit the field.

The revised function runs once per customer, for a customer whose country is known:

```python
def register_customer(customer_id, customer_country):
    profile = client.user_profiles.create(
        access_type="passthrough",
        external_user_details={
            "reference_id": customer_id,
            "country": customer_country,
        },
    )
    return profile.id  # save on the customer record and reuse
```

Review also applies when Claude Code writes the integration. After `claude update`, the `/claude-api user-profiles` subcommand of the bundled Claude API skill, run in the repository that builds your requests, edits code once you approve its plan and asks before sending test requests. An engineer should read the result before anyone turns on the setting, named in its final report, that starts sending IDs.